**How a launch finding gets its severity in product-legal**

Whether a legal finding stops a product launch depends on what the particular company tends to block, so three recorded patterns decide the handling. "Usually blocks" means a prominent flag and routing per the escalation table. "Usually requires work" means spelling out the work and estimating a timeline from the calibration table. "Usually FYI" means a note with no block. Claude is instructed to look these patterns up in `~/.claude/plugins/config/claude-for-legal/product-legal/CLAUDE.md`, finding by finding. The instruction is Step 4, "Calibrate severity", of the launch-review skill in the product-legal plugin of Anthropic's claude-for-legal repository on GitHub.